The CTO of a wedding-planning startup set up Claude Platform two years ago and hasn't touched the seating-chart assistant since. The developer who owns that assistant would like its access list to show just the three people working on it, but the CTO can't be taken off.

This follows from role inheritance. A person with the organization admin role automatically receives Workspace Admin access to all workspaces, and a person with the organization billing role automatically receives Workspace Billing access to all of them. For as long as someone holds either organization role, they can't be removed from a workspace.

The CTO is an organization admin, so **Remove member** for the seating-chart workspace isn't the route; the restriction lasts while that organization role does. Colleagues who are organization users or developers were added explicitly and can be removed from that workspace on the Claude Console's Members page.